**Microsoft 365 write tools and the December 9, 2026 change**

Write tools in Claude's Microsoft 365 connector let Claude send or change things, and on some work or school accounts they are blocked by default. On or after December 9, 2026, any that are still blocked by default will be turned on and set to Needs approval. The exception is an explicit admin choice: tools that an admin has set to Blocked stay off, and so does everything if the admin has set the whole connector to Blocked.